Step 4 of Anthropic's single-agent-loop-kit skill includes a trace review called "Read what went in and what came out." For every eval task that calls the new subagent tool, the trace is opened even if the task passed. Going in, the question is whether the call carried every fact the subagent needed. Coming out, it is whether the conclusion, with its caveats, reached the customer's reply unchanged, and the caveats are counted in the result and in the reply. These are the two handoffs the change adds, and a wording check can pass while one drops something.